Once a virtual mic or virtual video source is attached to a Zoom Video SDK for Linux session, the place to transmit data is its start-send callback. The mic's callback is `onMicStartSend`, and the video source's is `onStartSend`. Each device uses the sender pointer it saved during initialization, named `audio_sender_` or `video_sender_` in the Zoom plugin's examples. Audio leaves through `Send`, and video frames leave through `sendVideoFrame`.

```cpp
virtual void onMicStartSend() override {
    audio_sender_->Send(data, len, sampleRate);
}

virtual void onStartSend() override {
    video_sender_->sendVideoFrame(y, u, v, w, h, 0, rotation);
}
```